**When the ACME Travel portal in anthropics/commerce-agents shows an occupancy calendar, I assume the agent writes the numbers into it. Is that how it works?**

No. The agent supplies only two things: which stays to show and what date window to cover. Every figure on the calendar comes from `get_occupancy_calendar`. The presentation itself is `present_occupancy_calendar`, which the travel example registers in `api/occupancy.py`. So when a supplier asks how a soft stretch looks on the calendar for two properties, the merchant agent names those stays and the window, and the numbers that appear are the ones `get_occupancy_calendar` returns.